**I'm new to multi-agent setups. I have several agents researching one big question, and what one finds keeps changing what the others should look at. Should they pass events around, or is there something better?**

For that kind of work, Anthropic's April 10, 2026 post on multi-agent coordination patterns favors shared state, a persistent store that all agents read and write directly, over a message bus that routes published events. The condition is that agents build on findings that accumulate over time. The post's example is a research synthesis system that gathers knowledge continuously. Its agents come back to the store again and again, see what the others have discovered, and adjust their own investigations in response.